The build-connector skill in Anthropic's Small Business plugin gives Claude a fixed order for checking whether a connection to an owner's tool already exists. Claude looks first at the Claude connector directory and the MCP (Model Context Protocol) registry, then at Zapier, then at scheduled exports. It reports what it found and only then builds. What it builds is the Zapier connection, and it never hand-writes code against the tool's REST API.